Waiting for typed support isn't necessary when the Claude API has a field that the beta Anthropic Rust SDK doesn't model. On the way out, take the params you built and add the name and value:

```rust
let params = params.extra_field("new_parameter", true);
```

On the way back, convert the message to JSON and index into it:

```rust
let fields = serde_json::to_value(&message)?;
println!("{}", fields["new_field"]);
```

The conversion needs `cargo add serde_json` first. Expect null for any field that the response doesn't contain. The two tools are the SDK's `extra_field()` for requests and `serde_json::to_value()` for responses.